**Why a resumable thread needs a local copy**

A resumption token can still be valid well after the server has dropped the message thread that it came from. For that reason, an application that uses Claude API message threads together with the Resumable Messages beta holds three things itself: the token, the conversation and the complete blocks, even though the thread stores those blocks too. Not every thread response comes with a token. One case affects the local copy: a turn that produced no complete block and is never resumed still stays in it, as an `assistant` message whose `content` is empty.